Hana maintains an in-house evaluation in which every answer must arrive inside `<result>` tags for her grader to extract. Short questions pass. On long ones, after the API has condensed the conversation, the answers stop using the tags.

The cause lies in server-side compaction, the beta feature of the Claude Messages API (`compact-2026-01-12`) that summarizes history at a token threshold. Its default summarization prompt is task-agnostic by design, so it does not know what must survive for a particular task. For a benchmark, that means the original question and the answer-format instruction. Hana tells it through custom `instructions` on the `compact_20260112` edit, shown here in Python:

```python
context_management = {"edits": [{
    "type": "compact_20260112",
    "trigger": {"type": "input_tokens", "value": 200_000},
    "instructions": (
        "Restate the user's original question verbatim. Include this "
        "instruction verbatim: 'Provide your final answer wrapped in "
        "<result> and </result> tags.'"
    ),
}]}
```